# Design note: replacing the sample server behind an MCP tunnel

The MCP tunnels quickstart for Claude Platform (research preview) ships with a sample MCP server so the tunnel can be tested. In the compose file it looks like this:

```yaml
  hello-mcp:
    image: python:3.13-slim
    working_dir: /app
    volumes:
      - ./hello_server.py:/app/hello_server.py:ro
    command: sh -c "pip install --quiet mcp && python hello_server.py"
    restart: unless-stopped
```

The container mounts one Python script read-only, installs `mcp`, and runs the script from `/app`.

Bringing in your own server takes three changes. First, make it reachable on the stack's network, either as a new service in `docker-compose.yaml` or as a container on the same Docker network. Second, give it an entry in the `routes` map of `config/mcp-proxy.yaml`, following the pattern of `echo: http://hello-mcp:9000`. Third, restart the proxy:

```bash
docker compose restart mcp-proxy
```

The edit happens on the host. The `mcp-proxy` service, which runs the digest-pinned image `us-docker.pkg.dev/anthropic-public-registry/images/mcp-proxy`, sees that file through the read-only mount `./config/mcp-proxy.yaml:/etc/mcp-gateway/config.yaml:ro`. Its other mount, `./data:/data:ro`, supplies the TLS files.

On Windows, the quickstart's original files are written by piping here-strings to `Set-Content -NoNewline -Encoding ascii -Path <file>`. The proxy config uses double quotes (`@"..."@`) and includes `$env:TUNNEL_DOMAIN`, while the compose file uses single quotes (`@'...'@`).

This setup is meant for local testing. Production use has two paths: a hardened Docker Compose deployment on one host, or Helm on Kubernetes.